**Making MCP caching fields easier to adopt from an SDK**

A maintainer of a Model Context Protocol (MCP) SDK can ease adoption of result caching by shipping default values for the freshness period and the caching scope. An SDK that ships none is still compliant, because the choice is left to its maintainers. The fields concerned are `ttlMs`, the number of milliseconds a result stays fresh, and `cacheScope`, which is `"public"` or `"private"`. This allowance appears in SEP-2549 "TTL for List Results", created 2026-04-09. The proposal has Final status, and subsequent protocol changes appear in the current specification instead.